Priya supports a sales organization whose reps drag spreadsheets and PDFs into their chats with the Claude for Office add-in. Her team lead asks whether files carrying one particular label can be stopped at the moment someone tries to attach them.

The `file.upload` action in `access_policies` decides whether a file may be attached as an upload. It can be keyed off the attached file's own Microsoft Purview sensitivity label, and this works for Office files and PDFs. To refuse a label, Priya writes a `deny` whose resource type is `uploaded_file` and whose identifier matches the label's GUID:

```json
{
  "effect": "deny",
  "action": "file.upload",
  "resource": {
    "type": "uploaded_file",
    "identifiers": [{ "type": "mip_label_guid", "equals": "<guid>" }],
    "description": "Confidential - Restricted"
  }
}
```

The statement goes into the policy array that the claude-for-msft-365-install plugin adds to the add-in manifest.